**Decision Guide: Choosing an Ultipa Tool for a Running Instance**

According to its listing in the Claude marketplace, the Ultipa Model Context Protocol (MCP) server lets users work entirely through natural language to provision and operate instances, run GQL queries and graph algorithms, manage backups and firewall rules, and view metrics and billing. An MCP server supplies named tools that Claude can call. This guide matches common situations to the server's monitoring, administrative, and operating tools.

**To see how an instance is doing,** start with monitoring. Current figures correspond to `get_live_metrics`, earlier figures to `get_metrics_history`, and logs to `get_instance_logs`.

**When the logging level needs changing,** the administrative tool is `set_log_level`.

**If the admin password has to be reset,** the matching administrative tool is `reset_admin_password`.

**For an instance that should stop for a while,** use `pause_instance`, and bring it back with `resume_instance`. A restart is handled separately by `restart_instance`.

**Where a version change is wanted,** the operating tool is `upgrade_version`.

**Should the instance need a different name,** `rename_instance` covers it.

**If another instance is required, or one is no longer needed,** the tools are `create_instance` and `delete_instance`.

**After any change whose result must be awaited,** `wait_for_instance_status` corresponds to waiting for the instance to reach a status.

The first three situations draw on the five monitoring and administrative tools, and the remaining five draw on the eight tools for creating and operating instances.